Forty Slack channels at a nonprofit all need the same plugins and repository access. Lucía, the organization's systems coordinator, does not want to wire up each channel one by one.

Attach Bundle in the beta Claude Tag organization API lets her choose the scope. A Bundle groups grants such as Plugins, GitHub repositories, credentials, and domains, and a newly created Bundle is not attached to anything. This request attaches it to a Slack channel or a Slack workspace:

```
POST /v1/organizations/claude_tag/bundles/{bundle_id}/targets
```

A Bundle attached to a workspace can be used in the workspace and in every channel in it. If all forty channels belong to one workspace, Lucía attaches the Bundle once, at the workspace level. For grants that only the fundraising channel should have, she attaches a separate Bundle to that channel. The workspace or channel must already be set up.